**Q: I'm building an MCP client and designing the dialog that appears when a server asks the user for information. Are there rules, or is the UI entirely up to me?**

The interface pattern is yours to choose, but the Model Context Protocol 2026-07-28 specification sets requirements for elicitation, the feature through which servers request information from users via the client. Your client MUST clearly indicate which server is asking.

Three recommendations follow. The client SHOULD implement user approval controls, SHOULD allow the user to decline an elicitation request at any time, and SHOULD present the request so that the user can tell what information is wanted and why. Providing clear decline and cancel options in the UI is also a MUST.